# Questions and answers: which Claude Code release added it?

These answers cover versions 2.0.41 to 2.0.58 of Claude Code, Anthropic's agentic coding tool.

**When did Opus 4.5 become available in Claude Code?**
It was added in 2.0.51, together with updated usage limits for Claude Code users.

**How did Pro users get Opus 4.5?**
At first, in 2.0.51, they could purchase extra usage for access to it. Version 2.0.58 made the model part of their subscription.

**Which release introduced the desktop app?**
Claude Code for Desktop was introduced in 2.0.51, with the download at https://claude.com/download.

**Can Claude Code sit on the right side of VS Code?**
Yes. The extension added support for the secondary sidebar in 2.0.56, leaving the file explorer on the left. Two conditions apply: VS Code 1.97+, and sidebar set as Preferred Location in the config.

**Is the terminal progress bar optional?**
A setting to enable or disable it (OSC 9;4) was added in 2.0.56.

**Can a prompt-based stop hook be evaluated by a model of the user's choosing?**
Version 2.0.41 added the `model` parameter for that purpose. The SDK gained support for custom hook timeouts in the same release.

**How can output styles be distributed?**
Plugins gained support for sharing and installing them in 2.0.41.

**What happens to the git branch when a web session is teleported?**
Version 2.0.41 made teleporting a session from web set the upstream branch automatically.